`_run_delegate` lives in `commerce_common/execution.py` in Anthropic's anthropics/commerce-agents repository. It limits how many times a delegate can be called within one turn of a commerce agent, and the ceiling is the value of `max_delegate_calls_per_turn`. A delegate here is a `DelegateExtension`, the one shape that a second model call takes in the reference agents. The same file holds `BaseToolExecutor`, the base of both role executors.